**Q: The review drafts Claude Cowork wrote are decent, but they don't sound like me, and I can't tell which parts to double-check. Any quick fixes?**

There is a fix for each problem. For voice, drop an example you like into the working folder, such as a performance review you wrote and were happy with, and Claude Cowork matches its structure and voice. For checking, ask it to mark its own uncertainty by adding this line to your prompt:

```
flag anything you're not confident about
```

The flags tell you where to look first when you go through the draft.